**Q: One small team has a half-working feature, but they've got a workaround and aren't pushing hard. What priority and deadline would Claude assign with the customer-support plugin?**

That fits P3, labeled Medium, in the priority framework of the ticket-triage skill in Anthropic's customer-support plugin. P3 applies when a feature is partially broken but a workaround is available, a single user or small team is affected, the issue is inconvenient without blocking critical work, and the customer is not escalating urgently.

Under the skill's SLA (service-level agreement) expectation for P3, the customer should get a response within 1 business day, followed by a resolution or an update within 3 business days.